The relay server behind a coworking space's room-booking assistant forwards calls to Claude, and its maintainer has realized that anyone who learns the address could use it. She needs the iPhone app to identify itself each time it calls.

Claude for Foundation Models, the beta Swift package for Apple's Foundation Models framework on the OS 27 betas, handles this through the `headers` of its `.proxied` auth mode. Those headers go out with every request so that the proxy can authorize the caller. The proxy's address is not part of `auth:`; it is a separate `baseURL` argument:

```swift
ClaudeLanguageModel(
  name: .sonnet5,
  auth: .proxied(headers: ["X-App-Token": "..."]),
  baseURL: URL(string: "https://api.example.com/claude")!
)
```

A proxy that needs no headers gets an empty dictionary: `.proxied(headers: [:])`. In both forms, the proxy adds the Claude API credential server-side.